**Finding the spend cap field in Go, C#, Java or PHP**

A Go or C# developer setting a spend cap on a Claude Managed Agents (beta) session works with capitalized names: `Budget` holds `Type` and `MaxListCost`, and `MaxListCost` holds `Amount` and `Currency`. Reported spend and the pause reason are `ListCost` and `StopReason`. In Java or PHP the multi-word names start lowercase: `maxListCost`, `listCost`, `stopReason`. All of these correspond to the session budget fields otherwise written `max_list_cost`, `list_cost` and `stop_reason`.